To keep stored chats tidy, the developer of a houseplant care assistant strips out any blank entries before resending the conversation. After a move to Claude Opus 5.6, some follow-up questions return a 400 error saying "bound to a different conversation".

When a thinking block (the model's reasoning from an earlier turn) is sent back, the API checks that the system prompt, tools, and messages before it haven't changed. On Claude Opus 5.6, a Messages API request that fails this check returns that error by default, although the same request might succeed on Claude Opus 5.5. Leaving an empty thinking block out of the history can fail the check, and so can a change in an MCP server's tool list.

The developer should stop the cleanup and resend earlier turns unchanged, empty thinking blocks included. Changes to the system prompt or tools belong in new conversations.